**What to fix after renaming, refactoring or adding Zoom plugin docs**

So that future updates remain migration-safe, contributors track each deprecation and rename explicitly. Moving or renaming a doc also means revising the cross-links in the relevant parent `SKILL.md` files, and a refactor or version update means clearing out dead links and stale product claims. A newly added markdown file needs at least one parent navigation file from which it can be reached. All four duties appear in the pre-merge maintenance checklist of the partner-built Zoom plugin in anthropics/knowledge-work-plugins.